If Claude is filing tickets or editing pages in a company system on members' behalf, someone carries the risk of those changes, and in a Claude Enterprise deployment that person is the risk owner who accepted the arrangement by signing off. Claude gains this ability to modify a connected system only after the members' group has been moved beyond read-only on the connector, the link between Claude and that application. That step is the write access grant.